**Our consultancy invoices customers for Claude usage, but plenty of it comes from one-off Cowork sessions that never touch a project. Is that spend invisible to reporting?**

It doesn't have to be. Chat and session tags label work done outside claude.ai projects, in chats and in Claude Code and Cowork sessions, and a Usage and Cost Analytics API report can count that work along with your projects. A tag is a key with a value, such as `cost_code` set to `CC-4410`. Charging costs back to clients or departments when some of their work isn't in a project is one of the cases the feature is meant for. Check availability first: these reports are in beta and are offered only to eligible Claude Enterprise organizations.